A coworker who tries a freshly created Sign in with Claude app (beta) and can't get in is probably missing from its tester list. Until the OAuth app leaves its initial testing state, sign-in is open only to named testers, and the only one named automatically is whoever created the app. To let a coworker or anyone else try it, register the email address of their Claude account in the Claude Console. The field is **Test users** on the app's **Settings** tab; click **Add** after each address, then **Save changes**.